**Skills in Claude: What They Are and Who Builds Them**

A skill is a folder that holds instructions, scripts, and resources. Claude loads the folder dynamically to improve its performance on a specialized task. The purpose of a skill is repeatability: it teaches Claude one way to complete a specific job, such as producing documents under a company's brand guidelines, analyzing data through an organization's own workflows, or automating a personal task.

The loading mechanism is called progressive disclosure. A request arrives, Claude reviews the skills that are available, loads those that are relevant along with the information the task needs, and applies their instructions. Loading by relevance helps prevent context window overload. On many tasks, skills improve Claude's consistency, speed, and performance.

Skills differ in who writes them, and two types show the contrast well.

*Anthropic skills* are created and maintained by Anthropic. They include enhanced document creation for Excel, Word, PowerPoint, and PDF files. All users have them, and Claude invokes them automatically when they are relevant to a request.

*Custom skills* come from you or your organization and cover specialized workflows and domain-specific tasks. A custom skill might apply brand style guidelines to presentations, generate messages from company email templates, or structure meeting notes in a house format. Others create tasks in JIRA, Asana, or Linear by team conventions, run a company-specific data analysis, or adapt Claude to one person's work style.

A quarterly slide deck illustrates the division. PowerPoint creation is the kind of work an Anthropic skill covers, while the company's brand rules for that deck are the kind of knowledge a custom skill supplies.